Two features share one backend at a sports-league scheduling company: quick answers about fixtures through the Messages API, and a season planner built on Managed Agents sessions. The team calls the Claude API today, may move to a cloud provider, and wants request timings for both features in its monitoring tool wherever it lands.

Three platforms offer OpenTelemetry tracing in the Anthropic SDK for both the Messages API and Managed Agents, on all models:

- the Claude API
- Claude Platform on AWS
- Claude Models on Google Cloud (Anthropic managed)

On any of them, the SDK emits a span, a timed record, for each request, and the application's exporter sends it onward. The team installs the latest SDK and registers a tracer provider before the first call. For the planner, the SDK traces what the backend sends, such as session events, while API tracing covers the agent's work inside the session.